**Q: Which platform is the most restrictive on models for programmatic tool calling, and what's missing there?**

Claude Platform on AWS has the shortest list, at 15 models, and the whole Claude Mythos family is absent from it. Programmatic tool calling, where Claude's code calls your tools within a code execution container, is available there through the Messages API on Claude Fable 5.2, 5.1, and 5; Claude Opus 5.6, 5.5, 5, 4.8, 4.7, 4.6, and 4.5; Claude Sonnet 5.6, 5.5, 5, and 4.6; and Claude Haiku 5.5. For Mythos 5.2, 5.1, or 5, use the Claude API, Claude Models on Google Cloud (Anthropic managed), or Microsoft Foundry (hosted on Anthropic).